**How to bring up a service with the Zoom Contact Center iOS SDK**

This procedure follows the service initialization pattern that the partner-built Zoom plugin, in Anthropic's knowledge-work-plugins repository, gives for the Zoom Contact Center iOS SDK. The pattern has eight steps, and it ends with the SDK's view controller pushed by the app.

1. Build a `ZoomCCItem`, the item object that the pattern prepares first.
2. Select the channel type. The choices are `.chat`, `.video`, `.ZVA` and `.scheduledCallback`.
3. Populate either `entryId` or `apiKey`. Which value is filled in depends on the channel selected in step 2.
4. Get the service instance.
5. Set the delegate on that service.
6. Call `initialize(with:)`.
7. Call `login()` where it is required. This step is conditional, unlike the calls on either side of it.
8. Call `fetchUI` and push the view controller that it returns.

The steps fall into two groups. Steps 1 to 3 prepare the item, and the channel decision comes before the identifier because the identifier depends on it. Steps 4 to 8 work on the service. In that second group the delegate is set before `initialize(with:)` is called, any required `login()` follows initialization, and `fetchUI` comes last.